**Why did my Claude Desktop session stop asking for the Auto mode review? The diagnostic report has `not_requested` with `beta_rejected`.**

An earlier request that asked for the review got a `400`, `403`, `422`, `500`, or `502`, either from your LLM gateway or from the provider behind it, so the session quit asking. Your gateway's logs show which one refused. If it was the gateway, make it accept the `safeguards` field and both beta values, `dangerous-tool-use-2026-09-03` and `dangerous-tool-use-2026-10-15`. If it was the provider, handle it like `server_unsupported`: use a provider and model that run the review, or, only while Claude Code's built-in safety check hasn't ended (February 16, 2027, 18:00 UTC), turn off **Server-side Auto mode checks** for now.